**Who decides whether Claude learns where a download was saved?**

Whether Claude sees a download's path is a policy decision in the browser toolset of the Claude SDKs (beta, Python and TypeScript). The same policy also inspects uploads: each one has its paths and its document IDs vetted. Both responsibilities, screening what goes up and controlling the visibility of download paths, belong to a `BetaFilePolicy`.